**Letting a remote MCP server reach the Inspector's Events webhook**

A remote MCP server usually has no way to reach the address where the MCP Inspector receives Events webhooks by default: `http://<bind host>:<CLIENT_PORT>/webhooks/events`. That receiver is a `POST /webhooks/events` route on the same listener as the web UI. The fix is to run a tunnel or reverse proxy and put its URL in the web backend's `MCP_WEBHOOK_PUBLIC_ADDRESS` environment variable. A base URL such as `https://tunnel.example.com` is enough, since the path is added when the value does not already end with it.